**Worked example: planning and building a PDF skill with the skill-development workflow**

Suppose an author wants a Claude Code plugin skill that rotates PDF pages, and follows the workflow in the skill-development skill of the plugin-dev plugin (anthropics/claude-plugins-official).

Before creating a single file, the author writes down concrete uses, for instance a user asking to rotate a PDF. The author then plans resources by asking which scripts, references and examples those uses call for. Rotation code that would otherwise be rewritten repeatedly fits in a script such as `scripts/rotate_pdf.py`.

With the plan settled, the author runs the directory command that skill-development gives:

```
mkdir -p skills/skill-name/{references,examples,scripts}
```

Here `skill-name` is a placeholder, so the author substitutes the skill's own name before running it.

After writing SKILL.md and adding the planned files, the author works through the last three steps. Validation means checking the description, the writing style and how the content is organized. Testing means confirming that the skill loads on the triggers the author expects, such as the request to rotate a PDF. Iteration means changing the skill in response to how it is actually used.

Throughout, the author keeps to the three things that skill-development says to focus on. The trigger description, which tells Claude when the skill applies, should be strong. Progressive disclosure keeps detail in supporting files that load only when needed. The writing is imperative. The stated aim is a skill that loads when needed and gives targeted guidance.